A controller at an architecture practice notices that Claude's contractor-payment plugin has separate parts for lookups, onboarding and draft payments. He wonders whether each part follows its own conventions, or whether there is one place that sets out the common ground, including the limits.

In the Wingspan plugin for Claude, that place is the `using-wingspan-tools` component. It holds the shared rules that every Wingspan tool call follows, on four subjects: ids, paging, previewing a write, and what the tools cannot do. Its description says to load it before any Wingspan tool call. The rules are therefore common to a lookup through `checking-payments` and a write through `creating-draft-payables`, and the controller can look to this one component for how previews work and where the tools stop.